**Q: Toggling auto-sync on our Claude plugin marketplace gives "Cannot access repository." The GitHub App is installed and manual updates work. What gives?**

The likely cause is your own GitHub permissions. For a GitHub-synced organization plugin marketplace (Claude Team and Enterprise plans), whoever switches automatic sync on or off needs admin-level access to that repository on GitHub. Claude verifies this through that person's personal GitHub connection, which is separate from the Claude GitHub App installation. Someone without admin access sees "Cannot access repository. Ensure the repository exists and the Claude GitHub App is installed," even though the App is set up correctly and manual updates succeed. Reinstalling the App won't address that. Get admin access to the repository, or have someone who manages your marketplace and holds repository admin rights change the setting.